A PHP request to the Claude API that was meant to go out without a key still carries one under API version `2026-10-21` if it only nulls `X-Api-Key`. Likewise, a request that assigns `$otherKey` to `X-Api-Key` sends two keys. The SDK moved the key to a bearer header, so client-wide removal belongs in a middleware that drops `Authorization`, and per-request changes belong in the `Authorization` entry of `extraHeaders`.

```php
'extraHeaders' => ['X-Api-Key' => null]      // key still sent
'extraHeaders' => ['Authorization' => null]  // no credential

'extraHeaders' => ['X-Api-Key' => $otherKey]                // both keys
'extraHeaders' => ['Authorization' => "Bearer {$otherKey}"] // other key
```